# How to update a workspace on Claude Platform on AWS

These steps call the Update Workspace endpoint, which changes settings such as a workspace's name, color and tags, from Claude Platform on AWS.

1. **Build the URL.** The host is `aws-external-anthropic.$AWS_REGION.api.aws`, not `api.anthropic.com`, so your AWS Region is part of the hostname. The path stays `/v1/organizations/workspaces/$WORKSPACE_ID`.
2. **Sign the request with SigV4.** SigV4 is AWS request signing, and it takes the place of an `Authorization: Bearer` header. In curl, pass `--aws-sigv4` with the Region and the name `aws-external-anthropic`, give the access key ID and secret to `--user`, and send the session token in `x-amz-security-token`.
3. **Add the workspace header.** Send `anthropic-workspace-id: $ANTHROPIC_AWS_WORKSPACE_ID` as well as the `$WORKSPACE_ID` in the path. Anthropic's examples for `api.anthropic.com` and for Google Cloud have no such header.
4. **Keep the shared parts.** `Content-Type: application/json`, `anthropic-version: 2026-10-21` and the JSON body are identical in the examples for all three platforms.

```bash
curl https://aws-external-anthropic.$AWS_REGION.api.aws/v1/organizations/workspaces/$WORKSPACE_ID \
    -H 'Content-Type: application/json' \
    -H 'anthropic-version: 2026-10-21' \
    --aws-sigv4 "aws:amz:$AWS_REGION:aws-external-anthropic" \
    --user "$AWS_ACCESS_KEY_ID:$AWS_SECRET_ACCESS_KEY" \
    -H "x-amz-security-token: $AWS_SESSION_TOKEN" \
    -H "anthropic-workspace-id: $ANTHROPIC_AWS_WORKSPACE_ID" \
    -d '{
          "display_color": "#6C5BB9",
          "external_key_id": "ekey_01SDCCSbTxrXDpWc1phhtcfK",
          "name": "Workspace Name",
          "tags": {
            "env": "prod",
            "team": "platform"
          },
          "user_profile_id": "uprof_01SDCCSbTxrXDpWc1phhtcfK"
        }'
```

Every body field is optional, so send only what you mean to change. Two fields are permanent. `external_key_id` is write-once, requires customer-managed encryption keys (CMEK) to be enabled for the organization, and takes the key's ARN when the key is an AWS KMS key on this platform. `user_profile_id` can't be replaced or removed once it is set.